Your own server certificate is the option that keeps the certificate authority (CA) key in your own certificate system rather than in a Claude Enterprise MCP tunnel deployment. It is one of two ways to use your own certificates, and the other way, "your own CA," does not have this effect: the key is in the deployment there, as it is with a setup token. The cost of holding the key elsewhere is that you issue and renew the server certificate for the tunnel stack's proxy.